**Q: I lead operations, and I'm wary of AI answers I can't check. If I ask Claude about our company through the Ontora connector, can I actually see what the answer is based on?**

Yes, according to Ontora's listing in the Claude marketplace. It says that with the connector you can ask Claude questions about your organization and get answers "grounded in your team's knowledge and source evidence," and that you can review the supporting quotes, transcripts and reports. The listing also says you can find relevant people, teams and processes and explore how they relate to one another. The knowledge behind these answers is what Ontora gathers from employees through AI-led conversations.